To avoid a dependency, the author of a terminal pair-programming tool assembles Claude's streamed replies with her own parser. It collects readable text and ignores other events. The second message of a session then fails with ``Invalid `signature` in `thinking` block``.

Working with thinking blocks, which carry Claude's reasoning on the Claude API, involves summaries, signatures and the way blocks arrive in a stream. The summary is the readable part, requested by setting `display` to `"summarized"` in `thinking`. The signature must go back whole, and this 400 error means it was cut short, changed or sent empty.

Her parser lost the `signature_delta` event. Building the message with the SDK's helper keeps that event, and she stores the complete signature. A block with a signature and no text is still valid and is returned like the rest. For long waits, she resets the client's timer on every event or raises its timeout.